**`/mcp` when testing a plugin's connector in Claude Code**

The `/mcp` command shows the connection state of the MCP server that a plugin's connector references. Consider an example plugin whose `.mcp.json` uses a placeholder address:

```json
{
  "mcpServers": {
    "expenses": {
      "type": "http",
      "url": "https://mcp.example.com/mcp"
    }
  }
}
```

With this file, `/mcp` lists the `expenses` server as failed, since nothing is running at `mcp.example.com`. When the plugin's skill calls that server's tools, Claude reports that it can't reach the server.